Someone who had saved skills and local MCP servers in Claude (third-party) could bring both over starting with Claude Desktop v2.31226.0 (2026-10-08), provided importing that computer's third-party history was on. Each MCP server needed a confirmation of its command and settings before it could be added and started. The skills, by contrast, uploaded automatically into the person's own skills. The release added both under Settings > Import.